The `smb-onboard` checklist in Anthropic's Small Business plugin sets the pacing of its seven-question onboarding interview with a business owner. Claude is told to ask one question at a time and to wait for the full answer before moving on. When an answer is vague, one follow-up is fine, but the instruction is "do not drill further."